**Q: Do I have to fetch the prior event to diff an MCP server's managed auth settings, or does one record carry before and after?**

For six settings, one record carries both. On the Compliance API's `mcp_server_managed_auth_updated` activity, which tracks enterprise managed authorization (auto-connect) settings, fields without a "previous_" prefix describe the settings after the change. They are null when the server has no managed authorization settings afterwards.

These fields describe the settings before the change:

- `previous_allowed_scopes`
- `previous_authorization_server_issuer`
- `previous_built_in_roles_included`
- `previous_individual_auth_enabled`
- `previous_managed_auth_enabled`
- `previous_partner_tenant_id`

They are null when the server had no managed authorization settings before, which is always the case for a newly added server.